The `request-id` response header carries the identifier of a single Claude API request. In the Anthropic Java SDK, its value is exposed through the `requestId()` method, which is available when a call is made with raw responses. Anthropic asks for this value in any report about a request.

```java
HttpResponseFor<Message> message = client.messages().withRawResponse().create(params);

Optional<String> requestId = message.requestId();
```

In this snippet `client` is an `AnthropicClient` and `params` is a `MessageCreateParams`. Copy the resulting string into the report that you send.